**What goes back to Claude after tools run**

When one response from Claude asks for several tools, all of them get executed on the Model Context Protocol (MCP) server, not only the first. The follow-up request carries three things: the assistant turn (Claude's own reply that requested the tools), every tool result, and the tool definitions once more, so that Claude can keep calling tools across turns. This is how the tool loop works in `client.rb`, the Ruby client of the "Build an MCP client" tutorial, where `@mcp_client.call_tool` performs the calls.